**Q: We're moving a project to the 2.x Anthropic SDK. Am I correct that the Skills and Files APIs are generally available there? And what do skill objects look like now?**

You are correct. The CLAUDE.md of the Skills cookbook in anthropics/claude-cookbooks states that in Anthropic SDK 2.x the Skills API and the Files API are GA (generally available), reached as `client.skills` and `client.files`.

In that version, skill objects expose `display_name` and `latest_version_id`, and an individual skill version is addressed by its `id`. The cookbook still sends Messages requests that carry `betas=[...]` through `client.beta.messages.create()`, so the GA status of these two APIs does not change which method those requests use.